Samir generated a tiled mosaic background for the Claude Code Desktop app by reusing shapes many times. It is only 20 tags deep and has few masks, yet nothing appears.

The mosaic is a mod's backdrop `Svg`, and the Desktop app checks a product of two numbers in its `source`. The first is the deepest level of nested tags, counting the root `<svg>` as a level. The second is the link count: the total of `<use>`, `<pattern>`, `<mask>`, `<clipPath>`, and `<marker>` elements, capped at the number of `id` attributes. Past 4,096, the `Svg` isn't drawn.

Samir has 250 such elements and 300 `id` attributes, so 20 times 250 gives 5,000. Flattening to 16 levels gives 4,000, which fits. Keeping only 40 `id` attributes would cap the link count at 40, giving 800.